How many credentials can a provisioning script add to one Claude Tag Bundle? That depends on what the Bundle already holds. The Claude Tag API (beta, Claude Enterprise organizations only) accepts new credentials until the total reaches 100, and credentials that people added count toward that total along with API-added ones. `GET /credentials` returns the Bundle's current credentials as a paginated list. Once the Bundle holds 100, the next add request fails with `400` and the error code `credential_limit_exceeded`.